A security consultant has one saved multi-agent review that he wants to run on a different set of files for each client project. He has been duplicating the script and editing the file list every time.

In the TypeScript Agent SDK, the `Workflow` tool (v0.3.149 and later) runs such scripts, and its `args` field parameterizes them. Whatever goes in `args` is exposed to the script as the global `args`, for example a research question or a list of file paths. It accepts any JSON value, although the published typings render it as an object map.

```json
{
  "name": "file-review",
  "args": ["src/auth.ts", "src/session.ts"]
}
```

Arrays and objects must be passed as actual JSON values. A JSON-encoded string such as `"[\"src/auth.ts\"]"` is the wrong form. With `args`, one named workflow serves all of his projects.